Two colleagues at an electronics retailer split the work on a shopping assistant. One is adding a new visual element to the chat window. The other is preparing for customers who try to trick the assistant.

Each has a skill in commerce-builder, the Claude Code plugin from Anthropic's anthropics/commerce-agents repository. The front-end developer needs `commerce-ui-tools`, which holds rules for presentation tools, server-side enrichment, the event stream, and adding a component. Her colleague needs `commerce-trust-safety`, which holds rules for fencing, provenance and caps, identity, gate state, memory writes, and adversarial cases. Adversarial cases are the item closest to his task. Both skills load when a Claude Code conversation matches their description. The trust skill does not replace the retailer's own work: authentication, and the memory controls a deployment owes its users, are wired by the deployment.